**Reading the parentheses: "(Anthropic managed)" and "(Google managed)"**

Two offerings share the name Claude Models on Google Cloud, and the words in parentheses decide who handles customer data. The questions below show where the difference matters.

*Which company is the data processor?*
For Claude Models on Google Cloud (Anthropic managed), it is Anthropic. For Claude Models on Google Cloud (Google managed), it is the cloud provider, Google.

*Whose retention policy applies?*
The Anthropic managed offering keeps data under the same policy as the first-party Claude API. Claude Platform on AWS shares that policy too, so a team that knows the Claude API's retention rules already knows the baseline for both. The Google managed offering is governed by Google's data retention and compliance policies, which is where its equivalent controls are found.

*Can zero data retention (ZDR) be arranged with Anthropic?*
On the Anthropic managed offering, yes: ZDR is available on request. ZDR stops customer prompts and responses from being stored at rest once the API response has been returned, with exceptions for complying with law and combating misuse.

*What about protected health information (PHI)?*
HIPAA readiness, the arrangement under which data can be retained with safeguards that protect PHI, is offered on Claude Models on Google Cloud (Anthropic managed). Claude Platform on AWS offers it as well.

*If the retention policy is shared, are the HIPAA readiness requirements shared too?*
Don't assume so. Each of these two platforms has its own documented requirements for HIPAA readiness. An organization that met them on Claude Platform on AWS still needs to check the requirements written for Claude Models on Google Cloud (Anthropic managed), and the same holds the other way around.